Six skills divide up the Lucidchart and Lucidspark work in one Claude marketplace plugin. Writing reusable workflow skills belongs to `creating-lucid-skills`, and guidance on template documents to `find-and-use-lucid-templates`. Tasks such as searching, exporting and sharing fall to `lucid`. Audit and compliance diagrams come from `lucid-audit-artifacts`, flowcharts and process maps from `lucid-create-flowchart`, and BPMN 2.0 diagrams from `lucid-diagram-bpmn`. The plugin that bundles all six is named Lucid.